**Fine to export `ANTHROPIC_AUTH_TOKEN` everywhere?**

*I run a cURL check of linked customers for our Claude Platform OAuth app, with the operator service account's token in `ANTHROPIC_AUTH_TOKEN`. I was going to set it for the whole environment. Our SDK code uses Workload Identity Federation, so it should ignore the variable, right?*

It won't ignore it. The Anthropic SDK and the CLI would pick up `ANTHROPIC_AUTH_TOKEN` and use that token in place of Workload Identity Federation. Your cURL command needs the value for one header:

```bash
-H "authorization: Bearer $ANTHROPIC_AUTH_TOKEN"
```

Set the variable only in the place where you run cURL, and leave it unset for SDK and CLI processes that are meant to authenticate through federation. The status check belongs to the Claude Platform OAuth beta.